**Q: I thought `inferenceVertexCredentialsFile` only took service-account keys. We already generate Workforce Identity Federation configs. Usable?**

Yes. In Claude Desktop on 3P, that key accepts any Application Default Credentials JSON format for Google Cloud's Agent Platform. It can point to an `external_account` Workforce Identity Federation configuration, or to an `authorized_user` file produced by:

```
gcloud auth application-default login
```

`external_account` files come with two conditions. The `credential_source` must be of type `file` or `url`; `executable` sources are not supported. Claude Desktop also does not fetch the token from your identity provider in this setup, so separate tooling on the device has to obtain that token and write it to the configured location.